**`inference_data_privacy.safeguards_storage`**

`safeguards_storage` sets where the data that Anthropic's safeguards systems retain for a Workspace goes. It belongs to `inference_data_privacy` in the Claude API's beta Create Workspace endpoint, which requires `efs-2026-10-01` in `anthropic-beta` for that parameter. Type `external` sends the data, once the attach takes effect, to the External Storage named by `external_storage_id`. Type `internal` sends it to Anthropic's storage or, on a cloud provider's platform, to that provider's storage. Type `none` means the organization's zero data retention applies, and only `safeguards_storage` accepts it.

```json
{
  "safeguards_storage": {"type": "external", "external_storage_id": "estrg_..."}
}
```